**Three environments, one Helm command?**

*We run self-hosted Claude Managed Agents on Kubernetes with three environments. The restored server is up. Does a single `helm upgrade` bring all the sandboxes back?*

No, you need three runs, one per environment. First start any workers that you stopped. Then, from the top directory of the old release's archive, deploy the sandbox chart, which restarts the dispatcher:

```bash
helm upgrade cma kubernetes/chart --namespace cma -f cma-values.yaml --wait
```

On each run, swap in that environment's own Helm release name (`cma` here), namespace, and sandbox values file. Before the first run, copy out any `/workspace` files that you want from sessions created since the backup. Starting the sandboxes deletes those files permanently, even with idle cleanup off.